**Sorting captured requests before a preserved-thinking replay on Claude Fable 5.2**

Suppose you hold request bodies captured on an older Claude model and plan to replay them on Claude Fable 5.2 through the Claude API. The aim is to count prefix breaks: edits to `system`, `tools` or earlier `messages` that leave a replayed `thinking` block mismatched under the preserved-thinking check. Some captures fail before that check is reached, so sort them first.

| What the capture contains | Claude Fable 5.2 response | Handling |
|---|---|---|
| `thinking.type` set to `enabled` or `disabled` | Rejected before the check | Convert |
| `tool_choice` of `any` or `tool` | Rejected before the check | Convert |
| Non-default `temperature`, `top_p` or `top_k` | Rejected before the check | Convert |
| Assistant prefill as the last message | Rejected before the check | Convert; the probe won't |
| Advisor other than `claude-fable-5-2` or `claude-mythos-5-2` | 400 | Measure on the current model |
| `computer_20251124` tool, off Amazon Bedrock | 400 | Measure on the current model |

The prefill row needs attention. Anthropic's probe script, `drop_block_probe.py`, leaves a prefill as it finds it, and the 400 that follows is reported in the probe's "not evaluated" line. Read that line before trusting the totals.

The last two rows cannot be repaired in a capture. Measuring that traffic on the model it runs today works only when that model runs the preserved-thinking check.

Once the slice is sorted, probe it and write down two figures ahead of any fix: what fraction of conversations break at least once, and at which turn each one first breaks. Both come from the same slice. If the current harness has an eval score, note it too, treating it as a clean baseline only when those eval runs received no 400s from this check.